**Q: Just finished installing our Claude Enterprise MCP tunnel, and the server certificate's end date is way more than a month out. Can I mark auto-renewal as verified?**

Not yet. The daily renewal signs a new certificate only when 30 days or less remain, so a distant date looks the same whether renewal works or is broken. Write down the date you saw and check again once it's under 30 days away.

At that second check, working renewal shows an expiry date that is about 30 days away or more. If the date is closer than that, or has already passed, the certificate didn't renew or has expired, and you need to troubleshoot it. Do this for each install of the tunnel stack that uses the setup token or your own CA option.